**Stored but not yet usable: a 503 on Plugin version upload**

An upload of a new Plugin version can end in an in-between state: the version has been saved, yet it cannot be used. What finishes the job is a later version create on that same Plugin. Create Plugin Version (`POST /v1/organizations/plugins/{plugin_id}/versions`) signals this state with HTTP 503 and the `error_code` `registration_pending`. The endpoint is in the Plugins API, which only Claude Enterprise organizations can call, and which Claude Platform (Claude Console) organizations and HIPAA-readiness-enabled organizations cannot.